**Same result, different path, no answer yet**

The outcome you were still deciding on may already exist by the time you respond, reached through a route other than the call that asked you. An agent that stays active while a call is pending can find such a route. Expect this with async tools in Claude Managed Agents, the beta (header `managed-agents-2026-04-01`) mode where scripts make the agent's tool calls and a confirmation holds only the single call it belongs to.